**Q: Do my JSON schemas and sample code have to go under `specification/beta/` along with the spec for my MCP extension?**

They don't have to. SEP-3392, the Model Context Protocol's Extension Lifecycle process created 2026-09-25, requires the extension's specification itself to be at `specification/<stage>/<name>`, because that directory marks the extension's stage. Supporting material is treated more loosely: schemas, SDK packages, examples and similar files MAY live elsewhere in the repository. One recommendation comes with that freedom. An `ext-<area>` repository can group several related extensions, and a supporting file that belongs to just one of them SHOULD say which extension that is.